**When a colleague reloads the system firewall**

Aisha shares her Linux VMs with an operations team that sometimes starts or reloads the system firewall service. She worries that a routine change could silently remove the limits on her Claude Code self-hosted runners. Those limits are the runner egress rule, the nftables file that confines a runner's outbound traffic to the self-hosted Agent Proxy (public beta).

The risk is real: if `nftables.service` is installed and its config doesn't include the rule, a start or reload of that service leaves running runners with no rule. This applies even when the service is currently inactive. Before loading the rule, Aisha adds one line at the end of the service's config, such as `/etc/nftables.conf`:

```text
include "/etc/claude-runner-egress.nft"
```